A sales director worries that when reps ask Claude in a shared Slack channel to pull something through their own connected accounts, the result lands in front of everyone before the rep has seen it. On an Enterprise plan, Claude Tag, Claude working in Slack channels, has a setting for this. An Owner turns on `Require human review of every message`, found in the Personal connectors settings on the Claude Tag admin page, and the requester must then review every result before it posts. The director has to ask an Owner to make the change. The setting limits what reaches the channel; it does not limit what Claude Tag reads through a member's connector. To stop a connector from being used in channels, the organization blocks it under Organization settings › Connectors.